An on-call engineer sees an agent doing something it should not and needs it halted right away. On a host set up with the openshell-policy reference in `anthropics/claude-quickstarts`, which runs Claude Managed Agents sessions in NVIDIA OpenShell sandboxes, the kill switch is `agentpolicy stop`.

It can cover one session, every session of an agent, of an environment or of a profile (one kind of agent), or everything, always on this sandbox host:

```sh
agentpolicy stop --session sesn_... --reason "what happened"     # or --agent, --environment, --profile, --all
agentpolicy status                                              # lists the stops in force, and the ledger they are in
agentpolicy resume --session sesn_...                           # lifts the stop with that scope
```

She picks the flag that matches how far the problem reaches and gives a reason. Afterwards `agentpolicy status` shows which stops are in force and which ledger holds them, and `agentpolicy resume` lifts the stop that has the same scope.